**Diffing the two Python snippets in Anthropic's ticket routing guide, I see the `stream` argument in only one. Does the evaluation version stream, then?**

No. The ticket classification example doesn't stream Claude's response, because the code parses the whole reply at once, searching the finished text for the `<summary>` and `<intent>` tags. The difference you spotted is in how the two calls are written. The deployment version spells the setting out:

```python
message = client.messages.create(
    model=DEFAULT_MODEL,
    max_tokens=2048,
    output_config={"effort": "low"},
    messages=[{"role": "user", "content": classification_prompt}],
    stream=False,
)
```

The evaluation version makes the same `client.messages.create()` call with `stream` left out. In both, `DEFAULT_MODEL` is `"claude-haiku-5-5"`, and the code goes on to check `message.stop_reason` and read `message.content` from the returned message.